The committee at a land trust keeps debating between several campaign targets, and Hana, the campaign manager, has been duplicating a spreadsheet tab and retyping formulas for each new number.

One interactive visual in the Claude app replaces those tabs. When Hana types a campaign goal and asks for a gift pyramid (the goal divided into tiers from the largest gift down), Claude draws it inline. Every tier carries three numbers: the gift range, the number of gifts the campaign needs at that level, and the number of qualified prospects that realistically takes. Above the pyramid sits a slider for the campaign goal. As she drags it, every tier rebuilds. In her prompt she can add, "Let me drag the goal and watch the shape change."